Once a user has answered Claude's questions about a recurring process in Claude Cowork, Claude produces something that can be installed as it stands and that shows up among the user's skills after it is installed. Inside are a `SKILL.md` file with the instructions and whichever assets (raw materials), references (examples of good work) and scripts (code for repeatable steps) the process requires. This output is the skill folder.